Jackson bugs in older versions of the library can affect the Anthropic Java SDK, which relies on Jackson for JSON serialization and deserialization when it works with the Claude API. The SDK does not work around all of these bugs. For the ones it leaves alone, it expects users to upgrade Jackson. The SDK is compatible with Jackson 2.13.4 or higher and depends on 2.19.4 by default.